**Q: Outliner only works inside Claude Code, right?**

No. Outliner, the Claude marketplace plugin that brings your Apple Notes, Reminders, Calendar, Contacts, Messages and Mail into Claude, has two ways in, and which one you use depends on where you are working. In Claude Code, you use the `outliner` command. Everywhere else, you use the Outliner connector. The plugin's listing describes both routes as going through Outliner Pro on your Mac, so the command and the connector reach the same six Apple apps by way of Outliner Pro.